The strings `"direct"`, `"code_execution_20250825"`, `"code_execution_20260120"` and `"code_execution_20260521"` are the four caller values that a web search, web fetch or advisor tool definition can list in the beta Messages API of Claude Platform. The same four apply to all three tools. They are written as elements of an array, in the optional field named `allowed_callers`.

```json
{
  "type": "web_fetch_20260318",
  "name": "web_fetch",
  "allowed_callers": ["direct", "code_execution_20260521"]
}
```